**What is the `browser_state` block I see in browser use examples, and where does it go?**

It is a content block inside a `tool_result` for the browser use tool (`browser_toolset_20260801`) on the Claude API. When your application answers a `navigate` call, the result reports the tab that was loaded in this block. A text block can sit next to it:

```json
{
  "type": "tool_result",
  "tool_use_id": "toolu_01NRLabsLyVHZPKxbKvkfSMn",
  "toolset_name": "browser",
  "content": [
    { "type": "text", "text": "Navigated to https://example.com/docs" },
    {
      "type": "browser_state",
      "tabs": [
        {
          "tab_id": "tab-1",
          "title": "Documentation",
          "url": "https://example.com/docs",
          "active": true
        }
      ]
    }
  ]
}
```

The tab entry here gives a `tab_id`, the page `title`, the `url`, and an `active` flag. Your application produces the block, since it runs the browser.